Keeping a litigation portfolio comparable requires asking the same questions about each new matter. Once a matter has been identified and its conflicts check addressed, eight more topics remain: how it arrived, how risky it is, whether it is material, which outside counsel handles it, which internal owners are involved, whether a legal hold exists, what the key dates are, and what initial posture to take. These eight topics are steps 3 through 10 of `/matter-intake`, a skill in the litigation-legal plugin from the anthropics/claude-for-legal repository.